**`client.beta.memory_stores.memory_versions.list` (Anthropic Python SDK)**

The `client.beta.memory_stores.memory_versions.list(...)` method reviews the version history of a Claude Managed Agents memory store. A memory store holds files that persist across sessions, and every write to it is recorded as an immutable version along with the session that made it. Listing those versions lets an application audit what was written. The method belongs to the Claude Managed Agents public beta, and the SDK adds the required `anthropic-beta` header on its own.

```python
client.beta.memory_stores.memory_versions.list(...)
```